If a computer sleeps while Claude Code is streaming a response, Claude Code stops reading from that connection after wake and reports `Your computer went to sleep mid-response`. A dropped connection produces `Connection lost mid-response`, as does a proxy or gateway that cleanly closes the body too early. An overloaded or 5xx failure partway through the stream produces `Server error mid-response` from v2.1.199 on; before that version the partial output was discarded. Each of these messages is followed by `The response above may be incomplete.`